**`retry` in `PermissionDenied` output**

`hookSpecificOutput.retry` is the decision field of Claude Code's `PermissionDenied` hook, which runs after an auto mode denial. When it is `true`, Claude Code adds a message to the conversation telling the model it may retry the denied tool call; the denial itself is not reversed. With `retry: false`, or with no JSON returned, the denial stands and the model receives the original rejection message. Claude Code ignores `retry: true` when the classifier produced no verdict.

```json
{
  "hookSpecificOutput": {
    "hookEventName": "PermissionDenied",
    "retry": true
  }
}
```